**"Email invitations within your parent organization" on Claude Enterprise**

This beta Enterprise setting serves companies with several organizations under one parent organization. When an Owner turns it on, users can invite colleagues in the other organizations to an artifact, even with "Email invitations outside your organization" off. Those colleagues aren't suggested as you type, so enter the full work address, at a domain your company has verified. When only this setting allows invitations, the Invite option reads "Within your parent organization" for such an address, and any other address is refused.